**I'm new to this and keep seeing two Claude listings for Google Cloud. What separates them?**

There are two ways to build with Claude on Google Cloud, and a key difference is who acts as the data processor. With Claude Models on Google Cloud (Anthropic managed), Anthropic operates the service and is the data processor. With Claude Models on Google Cloud (Google managed), Google is the data processor. The Anthropic managed path was announced as generally available on October 22, 2026, and is aimed at customers who want full Claude Platform feature parity. The Google managed path remained available, and Anthropic recommends it for needs such as native Google Cloud integrations like Model Armor or Agent Engine.